**Q: Am I right that Jira Cloud's boards and sprints sit under a different URL path from the ordinary issue endpoints?**

Yes. Jira Cloud splits its REST endpoints across two path prefixes, as listed in the `jira-api` skill's endpoint reference in Anthropic's anthropics/claude-tag-plugins repository. The Platform API, which covers issues, users and search, is under `/rest/api/3/`. The Agile API is under `/rest/agile/1.0/`, and the reference files boards, sprints and epics under Agile. Both prefixes are appended to your site URL, for example `https://your-domain.atlassian.net`.

Each API has its own official documentation. The Platform API docs are at `https://developer.atlassian.com/cloud/jira/platform/rest/v3/`, and the Agile API docs are at `https://developer.atlassian.com/cloud/jira/software/rest/`.